A security reviewer at a publishing platform has seen a manuscript upload succeed and now wants to try tampered requests. The platform's MCP server receives Claude connector uploads through the experimental File Uploads and Downloads extension (`io.modelcontextprotocol/files`). An upload has two calls: the first returns a `requestState` value, and the second sends it back and runs the tool.

With curl, he starts each check from a new first call and confirms that the server refuses without running the tool:

| Bad call | Expected response |
| - | - |
| Changed argument, another user, or altered `requestState` | `-32602` |
| No token, or a made-up token | `401` |
| No upload, or bytes of another size | `isError: true` |
| No `upload` in the first call's declaration | `-32021` |

To alter `requestState`, he changes a letter in the middle or 10 places from either end. The declaration is the `io.modelcontextprotocol/files` entry in the call's client capabilities.